**`computer_20251124` and the newer computer use toolset**

`computer_20251124` is an earlier version of the computer use tool and the starting point of the migration path to `computer_toolset_20260801`. When the toolset arrived out of beta on the Claude API on August 19, 2026, the earlier beta versions remained available, so nobody was forced to upgrade. An integration that did upgrade had two areas to rework: the shape of its requests, and the way it handled the tool.